When a plugin in a Claude Enterprise organization's library marketplace includes a skill named the same as an existing organization skill, the Plugins API refuses the request. One way out is to go to claude.ai and remove the organization skill. The other is to try again with an upload or version that lacks a skill by that name. To learn which skill clashes, read `details.skill_name` in the error, which arrives as a `409` whose `error_code` is `skill_name_taken`.